Picture a plain `assistant` reply followed by two `role: "system"` entries: an empty one that only sets the effort level, then one with a text instruction. Alone, the empty entry could follow any turn. Paired with the text entry, it forms a group that carries content, and content-carrying system messages cannot directly follow an ordinary `assistant` turn, so the Claude Messages API responds with a 400 error. The cause is the rule for consecutive mid-conversation system messages (select models): they are judged together, and content in any one subjects all of them to the placement rules.